**Why a paycheck error differs from an invoice error**

"The machine assembles and checks, the owner decides" is a division of labor that rests on unequal stakes. An invoicing mistake can be put right the following week. A paycheck mistake leaves someone unable to pay rent, and nothing costs an owner a crew faster. On that argument, no finance workflow allows less error than payroll. This is the stated view of payroll-prep, the skill in Anthropic's small-business plugin that prepares pay runs.